A release engineer scripts Claude Code in non-interactive mode with `-p` and passes house rules through `--system-prompt-file`. Claude seems unaware of the branch and recent commits at the start of each run, although `includeGitInstructions` is `true`.

The cause is the replaced system prompt. In `-p` runs, the session starts without the git status snapshot (the branches, `user.name`, `git status` output and recent commits read at conversation start) whenever the prompt is replaced. Passing `--system-prompt` or `--system-prompt-file` replaces it. So does running a custom agent that has its own prompt, whether selected with the `--agent` flag or the `agent` setting.

Outside bare mode, the fix has two parts. She runs without a custom agent, and she supplies the house rules with `--append-system-prompt`, which adds instructions instead of replacing the prompt. The snapshot is then kept.